**Always allow on a personal connector tool in Claude Tag**

**Always allow** is a permission that a member sets for a connector tool under **Tool permissions**. It applies to personal connectors, the tools the member added to their own claude.ai account. When Claude Tag works on that member's request in a Slack channel thread, and the member has allowed the task with **Allow** or **Allow with review**, Claude uses a tool marked **Always allow** without asking the member.